**Q: We're rolling out Claude Desktop against Amazon Bedrock. Where do our users' chats actually get sent?**

Claude Desktop on third-party (3P), when configured with Amazon Bedrock, Google Cloud's Agent Platform, or Microsoft Foundry, sends conversation content to one place: the inference endpoint you configured. The app doesn't send prompts or responses anywhere else.

What happens after the content arrives depends on the provider. On Bedrock and Agent Platform, the cloud provider governs data handling. Microsoft Foundry is different: the Claude models behind that endpoint run in an Anthropic-operated service, so conversation content still reaches Anthropic-operated infrastructure, even though the app sends it only to your Foundry endpoint.